Drafting an email, sending an email and sending a notification each have a named tool in a CRM (customer relationship management) Connector available for Claude. The draft tool is `create_email_draft`, the sending tool is `send_email`, and the notification tool is `send_notification`. The Claude marketplace on claude.com shows these three among the 24 tools of the Day AI Connector.